A sales executive at a packaging firm tells the company's counsel to stamp a protective legend across the top of a letter to a customer, assuming the stamp alone will shield whatever the letter says.

The `/demand-intake` skill in Anthropic's claude-for-legal litigation-legal plugin takes a different view of settlement-communication protection. It states: "Protection attaches from conduct and context, not merely from labeling. The marker is a belt-and-suspenders choice."

So if the intake concludes that a demand letter should be protected as a settlement communication, two things follow. The draft will include the settlement-communication marker. It will also be structured so that its substance, a discussion of compromise, supports that posture, and the label does not carry it alone. For the packaging firm's counsel, the question to put to the executive is whether the letter actually discusses compromise or only asserts the company's rights.